# Troubleshooting a request hook on the self-hosted Agent Proxy

These entries cover the request hook, the `request` executable that Claude Code's self-hosted Agent Proxy runs before Anthropic's check.

**The hook doesn't seem to run after a restart.** Open the proxy's log from that start and read through the `agent_proxy_listening` line. An `agent_proxy_hook_missing` line there means that the hooks folder or `request` didn't exist and that the proxy started without a hook. A correct install shows no such line.

**A session got a 403, and its origin is unclear.** Both the hook and Anthropic's check can produce a 403. To confirm the hook, send one request from a session that the hook blocks or answers, using a path that doesn't exist or another safe target. Then find that request's `agent_proxy_hook_answered` log line and check that its `reason` is `block` or `respond`.

**Requests wait and then fail with 503 under load.** The `SELF_HOSTED_AGENT_PROXY_HOOK_MAX_PROCESSES` setting caps how many hook runs happen at once. Past that number, requests wait, and the proxy answers 503 if no run ends within the timeout. Keep the hook fast.

**A manual test printed nothing.** The hook answers with its exit code, so run `echo $?` right after the command that pipes a sample request into it. The test succeeds when the code is 0 (pass), 2 (block), or 3 (respond) and the hook finished well within its timeout. With exit 3, also check that the hook wrote a complete HTTP response. In the running proxy, any other exit code makes the proxy answer 503.